Filling in a PDF form raises two concerns that Anthropic's pdf skill addresses in the performance tips of its advanced reference, REFERENCE.md in anthropics/skills. One is timing of checks: form fields should be validated ahead of processing. The other is keeping the form's structure intact, and the tool that the reference credits with doing so better than most alternatives is the JavaScript library pdf-lib.